Kwame tutors adults in bookkeeping and loses time going back and forth over lesson slots. He would like Claude to see when he is busy and book a session with a student from his address book. With the Titan Email plugin, which connects Claude to a Titan business email account, Claude can check availability and book meetings. The calendar tools named in its Claude marketplace listing are `getCalendarList`, `getBusySlots` and `insertEvent`. The listing also includes `getCurrentTime` and, for contacts, `lookupContacts`. Booking needs care: events are created with invites, and the listing warns that creating events notifies other people, so Kwame should review each one before approving it. Whether these features are available to him depends on his Titan plan, which varies by provider.